**In what order do I tackle a Claude Opus 4.8 migration?**

*My lead handed me a Messages API service on `claude-opus-4-8` and said "get it onto Claude Fable 5.2." There seem to be two lists of changes. Which one is mine?*

Both are. Begin with the changes particular to Claude Opus 4.8, such as thinking running on requests that omit the `thinking` field and the loss of Priority Tier support. After that, complete every step of the Claude Opus 5 to Claude Fable 5.2 migration, with your own ID as the one being replaced:

```python
model = "claude-opus-4-8"  # Before
model = "claude-fable-5-2"  # After
```

When the two lists conflict, go with the Claude Opus 4.8 guidance. Services on a Claude Opus model older than Claude Opus 4.8 have additional steps beyond these.